**Q:** Reviewing a pull request where a colleague added a custom socket factory, trust manager and hostname verifier to our Claude client in Java "as best practice." Are those hooks real, and is this a good default?

**A:** The hooks are real, but this isn't a good default. `AnthropicOkHttpClient.builder()` in the Anthropic Java SDK accepts three HTTPS/SSL components:

```java
AnthropicClient client = AnthropicOkHttpClient.builder()
    .fromEnv()
    .sslSocketFactory(yourSSLSocketFactory)
    .trustManager(yourTrustManager)
    .hostnameVerifier(yourHostnameVerifier)
    .build();
```

Most applications should leave all three alone and rely on the system defaults. Those defaults contain special optimizations, and modifying the implementations can lose them. Unless your colleague can name a concrete reason your app needs custom SSL handling, ask them to remove the calls.